Reading a single web page, reading a batch of pages at once, and checking plan and credit status are three separate jobs, and one Claude marketplace plugin gives each its own tool. A single page goes through `read_url`, a batch through `read_urls`, and account status through `check_usage`. Together these make up the tool list of the Lyrenth plugin.